**Do I need to undo `WithOptions` afterward?**

*In the Anthropic C# SDK I called `WithOptions` to use a shorter timeout for one job. Should I reset the client when the job ends? And does each call open new connections?*

No on both counts. `WithOptions` applies a modified configuration temporarily and does not affect the client or service that you called it on, so nothing needs to be restored. It also reuses the same connection and thread pools as the original.

```csharp
var quick = await client
    .WithOptions(options => options with { Timeout = TimeSpan.FromSeconds(42) })
    .Messages.Create(parameters);

// Still uses the original configuration
var normal = await client.Messages.Create(parameters);
```

The method is available on any client or service in the SDK, not only on the top-level `AnthropicClient`.